Working out which regulators plausibly belong on a watchlist starts with the company's line of business, since a services firm, a SaaS vendor and a hardware distributor need completely different playbooks. A link is enough, whether to the latest 10-K, a Wikipedia article, an "about" page or the company website. A single sentence also works if it covers what is sold, to whom, and whether by subscription, marketplace, channel or direct sales. Anthropic's `/regulatory-legal:cold-start-interview` skill, in the claude-for-legal repository, treats this as its most important piece of context.